**Q: Can lawyers actually use Claude for client work, or does that put privilege at risk?**

Anthropic's answer is that they can, provided the configuration and the working practices are right. It takes the position that lawyers and legal teams can use Claude for research, drafting, contract review, and litigation prep without endangering privilege or client confidentiality.

That position comes with limits that Anthropic states itself. It reflects Anthropic's own view of its products and the public legal record as of June 2026, and it is not legal advice. What is right for a given practice depends on the jurisdiction, the clients, and the matters involved. Whether a particular Claude setup meets your confidentiality or privilege obligations is a question for your own counsel.